Operating Metrics, Tab 5 in the datapack-builder skill's standard workbook, holds non-financial KPIs (key performance indicators) and operational data. The skill belongs to the Investment Banking plugin in Anthropic's financial-services repository, and it describes the tab's contents as industry-dependent. The listed items are unit volumes, customer counts and locations, productivity metrics (revenue per employee, per store, per unit), capacity utilization, market share, customer retention/churn rates and industry-specific KPIs.